Initial code and first-draft lessons are the two kinds of output Claude supplies at one education company. The code is for educational games and interactive components, and it undergoes review by a human engineer before it is deployed. The lesson drafts go to experienced teachers, who turn them into engaging learning experiences. Anthropic's case study describes this split between software development and content creation at Super Teacher, the elementary-school AI tutoring platform.